An instructor named Mei is preparing a workshop on secure coding with Claude Code, and she expects a student to ask at which moments a security add-on steps in while the assistant is using its tools. Her example is Cortex AppSec (Palo Alto Networks), a Claude Code plugin whose marketplace listing advertises real-time SAST (static application security testing) guardrails and supply chain package risk enrichment.

The listing names two components that are defined by their timing. PreToolUse runs before a tool call, and PostToolUse runs after a tool call. On her slide, Mei draws a single tool call in the middle, writes PreToolUse ahead of it and PostToolUse behind it, and can tell the class that the Cortex AppSec plugin includes a component for each side of the call.